**Is there a Claude plugin for getting CKEditor into my project?**

Yes. The Claude plugin marketplace on claude.com lists a plugin named CKEditor. Its job is to help you install, configure and integrate CKEditor 5, a rich-text editor, in any JavaScript project. The plugin handles both the free edition and the premium edition of CKEditor 5, so you can use it whichever license you plan to run. Its listing sums this up as: "Install, configure, and integrate CKEditor 5 (free and premium) in any JavaScript project."